**Troubleshooting the browser toolset in the Anthropic TypeScript SDK**

These entries cover `browser_toolset_20260801`, used with a driver that extends the beta class `BetaAbstractBrowserToolset20260801`. Members are the individual tools of the toolset, such as `navigate` or `screenshot`.

**A call hangs inside a member.** Look for `run` or `toolResult` in the member's body. Either one, invoked from within a member, ends up waiting on itself. Call the other member's method directly.

**A member you wrote is sent as `enabled: false`.** That value goes to the API for every member the driver does not override. Check two things. An arrow-function field compiles without being detected, so rewrite it as a method. For the `type` member, the method to override is `type_`, with an underscore at the end.

**Browser actions keep running after a refusal.** This concerns manual loops, which pass `browser.toJSON()` in the `tools` of `client.beta.messages.create()` and answer calls with `await browser.toolResult(use)`. Refusals and failures arrive as `is_error` results, so inspect each result and execute none of the turn's later browser actions once you see one.

**Some `tool_use` blocks have no answer.** Skipping an action does not remove the need to respond to it. For each skipped browser call `use`, send an error result:

```ts
const { id: tool_use_id, toolset_name } = use;
results.push({
  type: 'tool_result',
  tool_use_id,
  toolset_name,
  is_error: true,
  content: 'Not executed: an earlier action in this turn failed.',
});
```

**Non-browser calls reach the driver.** Filter a manual loop on `use.toolset_name === browser.toolsetName` before calling `toolResult`.